**`claude_code.interaction` span**

`claude_code.interaction` is the span in Claude Agent SDK traces that wraps one turn of the agent loop. It starts when a prompt is received and ends when a response is produced. Three other span types are its children: `claude_code.llm_request`, `claude_code.tool` and `claude_code.hook`. The span appears when `CLAUDE_CODE_ENHANCED_TELEMETRY_BETA=1` is set, and because tracing is in beta, its name and attributes may change between releases.